**Telling apart latency edits to a Claude API application**

When several speed edits are merged into one patch, nobody can say which edit caused which effect. It also matters how far each edit was verified. A change with both a timing and an eval check behind it is tagged *measured*; one that has at most a timing is tagged *quality not checked*; a third tag, *proposed*, completes the set. Delivering one tagged diff per change covers both needs for Claude API latency work.